Platform engineer Nikos has a runbook with two curl commands against /v1/organizations/external_keys on the Claude API. One adds an entry and the other prints what exists. His team is moving its runbooks into a Go command-line tool, and he looked under `client.Organization.APIKeys` without finding a create method.

External keys are a separate resource in the Anthropic Go SDK (anthropic-sdk-go), found under `client.Organization.ExternalKeys`. The `New` method creates one with POST /v1/organizations/external_keys and returns a `*anthropic.ExternalKey`. The `List` method sends GET to the same path and returns a `*pagination.PageCursor[anthropic.ExternalKey]`.

```go
// body is an anthropic.OrganizationExternalKeyNewParams.
// query is an anthropic.OrganizationExternalKeyListParams.
key, err := client.Organization.ExternalKeys.New(ctx, body)
if err != nil {
	return err
}
page, err := client.Organization.ExternalKeys.List(ctx, query)
```

The params types carry the `OrganizationExternalKey` prefix, while the returned object type is the shorter `anthropic.ExternalKey`.